**Processor: Anthropic's role in Claude for Work**

"Processor" is the term for Anthropic's role regarding the data in a Claude for Work account, which is an account on the Team or Enterprise plan. As Processor, Anthropic handles the data submitted by the customer's Users on behalf of that customer. The counterpart role is "Controller," and it belongs to the commercial customer that created the account under Anthropic's Commercial Terms of Service.